The specification work of the Model Context Protocol (MCP) Interceptors Working Group goes beyond the two interceptor types (validators, which return pass/fail decisions, and mutators, which transform payloads) and the lifecycle event hooks. The charter of 2026-04-21 also puts three more topics in scope: a trust-boundary-aware execution model, priority-based chain ordering, and audit mode semantics. All are to be defined through SEPs, the proposals that specify the interceptor primitive.